`SendMessage` in Claude Code verifies that a name still refers to the same agent it reached earlier in the conversation. If a newer agent has taken the name, such as a re-spawned background agent that reused it, Claude Code refuses the send instead of delivering it to the wrong agent. The error reports which agent the name now reaches, so Claude can retarget. The check covers only the current conversation and resets on `/clear`.